An agent that needs to search the web, produce research backed by citations, or pull content out of pages can get skills for all three from one plugin on claude.com's Claude plugin marketplace. That plugin is You.com Agent Skills, and the skills it supplies come from You.com. Its listing describes them as "You.com agent skills for web search, research with citations, and content extraction."